**Q: Two cosmetic annoyances in my initiating-coverage charts: the axis labels run into each other, and the colors look amateurish. Any recommended fixes?**

Both problems appear in the troubleshooting guide for Task 4 (Chart Generation) of the initiating-coverage skill in anthropics/financial-services. For axis labels that overlap, either rotate them, for example with `rotation=45`, or reduce the font size. If you shrink the text, keep in mind that Task 4's visual-quality checklist allows no font smaller than 9pt. For colors that don't look professional, switch to an established palette such as Tableau10, or define custom corporate colors. Whichever palette you choose, the same checklist asks for a color scheme that stays consistent across all charts.